A tool result becomes part of the session history, and an MCP server is able to put a token it received into one. The same server may also use the token or hand it on, so an MCP server belongs on your list only if you trust its operator. People count too: starting or messaging an agent's sessions exercises that agent's access. Weigh both points before setting up workload authorization grants, the beta per-agent OAuth token feature of self-hosted Claude Managed Agents.